**The commits aren't on our Git host, yet the server logged success. How is that possible?** The `git push ref` line from our self-hosted Claude Managed Agents server shows an `outcome` of `ok`.

Those two observations can coexist. The server's `git push ref` log line can record an `outcome` of `ok` even when the Git host rejected the push, so the log entry isn't proof that the commits arrived. The reliable check is the branch itself. Look at it on your Git host and verify that the agent's changes are there, and treat the work as saved only after that. If your team has been closing out agent tasks based on the log line, replace that step with a check on the host.